**Panicking a little: I grouped Claude usage by `user_profile_id` and got back one row, `null`. Does that mean none of our customer IDs arrived?**

Not necessarily. A report from the beta Usage and Cost Analytics API that holds only a `null` row might be leaving out your user profiles. Verify with checks that don't need the report:

* Count end-customer requests in your own logs that went out without the ID. Logs show what you sent, not what arrived.
* On each code path, send a malformed ID such as `not-a-profile`, then a real ID. A `400` followed by success means the API reads the ID there.
* On the Claude API, open a Messages API request on the Claude Console **Logs** page and look for **User profile**.
* Ask your account team.